`sessionIdleTimeoutMins` is a field of `ZoomVideoSDKSessionContext`, the object passed to `joinSession` in the Zoom Video SDK for Linux. According to the video-sdk/linux skill in the Zoom plugin from anthropics/knowledge-work-plugins, it holds the session's idle timeout, counted in minutes. The value 0 is special: it means the session never times out. The skill's own example assigns 40.

```cpp
ZoomVideoSDKSessionContext session_context;
session_context.sessionIdleTimeoutMins = 40; // 0 = never timeout
```